Genealogy hobbyists pay a flat fee for a family-history report, so the developer of the site needs a ceiling on what each agent run may cost. A first attempt used a timer in the C# service as a rough stand-in for spending.

Claude Managed Agents (beta) offers a session budget for this, set through `Budget` in `client.Beta.Sessions.Create` in the Anthropic C# SDK:

```csharp
var session = await client.Beta.Sessions.Create(new()
{
    Agent = agent.ID,
    EnvironmentID = environment.ID,
    Budget = new() { MaxListCost = new() { Amount = "2500", Currency = "USD" } },
});
```

Two details matter. `Amount` is a string counted in cents, so `"2500"` means $25.00, `"500"` means $5, and `"25"` would be only 25 cents. The timing is also fixed: a budget can't be added after the session is created, so the site has to decide on the figure before it starts each report's run.